**Do the EFS ingest, read and maintenance roles all get identical KMS permissions?**

No, the grants match what each role does. In the CloudFormation template for a customer-held S3 bucket with Enterprise Frontier Safeguards (EFS), the read role receives `kms:Decrypt` alone. The ingest and maintenance roles, which write objects, each receive `kms:GenerateDataKey` and `kms:Decrypt`.

Two limits apply to all three grants. The resource is `RetentionKey`, the key that encrypts this bucket, and the call has to arrive through S3. The read role's statement shows both limits:

```yaml
- Sid: DecryptThroughS3
  Effect: Allow
  Action: ["kms:Decrypt"]
  Resource: {"Fn::GetAtt": [RetentionKey, Arn]}
  Condition:
    StringEquals:
      kms:ViaService: {"Fn::Sub": "s3.${AWS::Region}.${AWS::URLSuffix}"}
```